Every turn sent to the company gateway began failing after a Claude Desktop update, and Dmitri, the network engineer for a third-party (3P) deployment, saw nothing new on the gateway itself. Its certificate listed only IP addresses and came from the company's certificate authority (CA), which limits the DNS names it may cover.

Claude Desktop v5.11492.5 (2026-11-13) changed certificate checks for third-party deployments. Under a company CA that limits DNS names, a certificate with IP addresses but no DNS name is refused if its common name is an IP address or a domain the CA does not allow. Turns to such a gateway fail until its certificate lists an allowed DNS name.

Dmitri's fix is on the gateway: he has the certificate reissued with a DNS name that the company CA allows.